TypeScript code that needs an accurate Claude token count passes a model ID and a list of messages to the Anthropic TypeScript SDK and awaits the answer. The method name is written in camelCase, `countTokens`, while the result field holding the number is in snake_case, `input_tokens`. Here `client` is the SDK client, `model` is the inference model's ID, and `messages` is the content being counted.

```typescript
const tokens = (await client.messages.countTokens({model, messages})).input_tokens;
```